A chief operating officer at a mid-sized biotech has approval to try AI on a small scale and wants to know what a first trial run should accomplish. Anthropic's "Enterprise AI Transformation Guide for Life Sciences" addresses this in its Step 2, titled "Launch a pilot." A pilot is a limited first project that tests AI on real work. According to the guide, a good one does two things at once: it delivers quick wins, and it builds capability. The guide gives the officer three instructions for getting there. She should choose projects carefully, show cross-functional potential so that other departments can see uses of their own, and learn rigorously from every experiment she runs.